Writing a Model Context Protocol (MCP) server in Go takes two steps to get the SDK in place: fetch it into the module, then import it in code. One path serves for both. On the command line, on macOS, Linux or Windows alike, the install command is:

```bash
go get github.com/modelcontextprotocol/go-sdk/mcp
```

Inside the import block of a file such as `main.go`, the MCP Go SDK appears as `"github.com/modelcontextprotocol/go-sdk/mcp"`.